Rewording an old message, altering the tool list, or editing the system prompt between two requests has a consequence on Claude Fable 5.2: thinking blocks that come later in the history than the edit are no longer valid. What follows depends on the endpoint. With default settings, a batch submitted through the Message Batches API has those blocks discarded, whereas the Messages API refuses the request outright. The mechanism behind both outcomes is preserved thinking, which Claude Fable 5.2 uses.